**`REVIEW.md` and `CLAUDE.md` in Claude Code Review**

`REVIEW.md` and `CLAUDE.md` are the two files used to customize Claude Code Review, the managed service that reviews GitHub pull requests. They change what Claude flags in a repository's pull requests. For example, when the same kind of finding keeps coming back on pull requests, an author can ask a maintainer to add a rule to `REVIEW.md`.